To learn who uploaded a particular build of a plugin and what notes accompanied it, a Claude Enterprise administrator reads the plugin version object in the Plugins API. The uploader appears in `created_by`. The notes appear in `release_notes`, as sent with the upload, and claude.ai displays them in its version history. The same object reports that build's own `display_name`, `description`, `manifest_version`, `content_scan`, `components` and `reach`, which match the set of fields a plugin object carries for the version that members are currently served.